**Briefing: The Tools Declared by the `review-pr-ci` Command**

**Subject.** `.claude/commands/review-pr-ci.md` is a slash command in the anthropics/claude-cookbooks GitHub repository for automated pull request review. Its frontmatter, the metadata block at the top of the file, lists the tools it may use under `allowed-tools`.

**The declaration.**

```
allowed-tools: Bash(gh pr diff:*), Bash(gh pr view:*), Bash(gh pr review:*), Bash(git diff:*), Bash(git log:*), Task, Read, Glob, Grep
```

Five entries are Bash patterns: three for `gh pr` subcommands (`diff`, `view` and `review`) and two for git (`git diff` and `git log`). The other four are Task, Read, Glob and Grep.

**Reading the pull request.** Two of the `gh` entries match the command's opening step, in which Claude gathers the pull request's details and diff. `$ARGUMENTS` stands for the PR number.

```
gh pr view $ARGUMENTS
gh pr diff $ARGUMENTS
```

**Writing to GitHub.** The third `gh` entry matches the final step. Claude posts the review with `gh pr review $ARGUMENTS --body "YOUR_REVIEW_BODY"`, followed by one of `--approve`, `--request-changes` or `--comment`.

**Delegating the review.** Task is the tool named in the middle of the workflow, where the diff and changed files go to an agent with `subagent_type: "code-reviewer"`.

**Warning.** According to the command file, `gh pr review` prints nothing when it succeeds. Claude is therefore instructed to run it a single time and not to retry because of empty output.